Before connecting another tool to Claude, a freelance translator named Yusuf wants a clear inventory. He needs to know whether it covers only billing or also the earlier stages, such as winning work and agreeing on terms.

The Bonsai plugin for Claude lists six key feature areas. CRM holds contacts, companies and notes about clients. Deals tracks leads, deal values and pipeline stages. Proposals and contracts drafts proposals, contracts and quotes from the user's templates. Projects handles budgets, tasks and due dates. Time tracking logs hours and shows what is still unbilled. Invoices creates one-off, recurring or subscription invoices. For Yusuf, that means billing is one of six areas, and the earlier stages he asked about fall under deals and under proposals and contracts.